**SearchFit SEO's autonomous agents**

SearchFit SEO, a free search engine optimization (SEO) plugin for Claude Code, includes 3 autonomous agents in addition to its 11 skills. Its marketplace listing gives each one a job. The SEO Auditor produces scored audit reports. The Content Strategist builds full content plans. The Competitor Analyzer identifies market opportunities.